**Q: I administer Claude Code for our company. How do I apply a web-fetch rule to everyone? One developer also says the rule in her own settings file does nothing.**

Put the rule in managed settings. A `WebFetch` permission rule there, such as `WebFetch(domain:example.com)`, applies to your organization. WebFetch is the tool that Claude Code uses to look things up on web pages.

For the developer's problem, check whether your organization sets `allowManagedPermissionRulesOnly`. With that setting in place, Claude Code ignores rules in a user's own settings file for `WebFetch` calls. Editing her file won't help in that case, so she needs you, as the administrator, to add the rule to managed settings.